**What triggers "path escapes plugin directory": written paths and symlinks**

Claude Code's "path escapes plugin directory" check rejects two kinds of outward-leading component paths. One is a path that points outside the plugin as written, such as `../shared-utils`. The other is a symlink that leads outside the plugin and is not among those the marketplace symlink rules allow. In the symlink case, the message adds the location the path resolves to:

```text
commands path escapes plugin directory: ./commands/deploy.md — it resolves to /home/user/shared/deploy.md, outside the plugin directory
```